**Does Claude Desktop resume an interrupted turn on an SSH host by itself, or wait for me?**

It depends on what interrupted the turn. While connected to the host, Claude Desktop can continue an interrupted turn by itself, even with no one at the device, and it does so in the session's permission mode.

The exception is the unattended time limit, which an administrator can set on a Linux host to stop Claude Code engines after a period with no connection. If Claude Desktop knows that this limit ended the turn, it waits for you instead, and you continue by selecting **Try again** or sending a message. A turn that Claude Desktop continued by itself is also ended by the limit once no one has been connected for that long again.